Dmitri operates a hosted MCP server for ski-resort snow reports. People connect to it over the internet, and nothing gets installed. He was about to create an empty npm package just to have something to list.

The placeholder is unnecessary. The MCP Registry, currently in preview, can publish the metadata of a remote-only server, meaning one available only at a public remote endpoint, with no package at all. Dmitri skips the Node.js and npm prerequisites, skips adding the `mcpName` verification property to `package.json`, and skips publishing to npm. He starts by installing the `mcp-publisher` CLI tool and describes the endpoint in a `remotes` entry in `server.json`.

One requirement stays: the remote URL must be publicly accessible.